**Writing with Claude Cowork at Brainlabs**

Brainlabs preloaded Claude Cowork with the company's style guide and with each person's individual writing style. According to Anthropic's case study, drafts at the media agency come out around 80% of the way there in Brainlabs' voice instead of starting from a blank page. Writing is a daily part of almost everyone's job at the company. Global CEO Dan Gilbert said, "That's a real quality lift, especially for people whose core job isn't writing."